Up to 100 seats make up a single grant, which pairs one team with its declared use case, and organisations are not limited to one. To gain another, the organisation's admin submits an additional use case through the Verification Portal, and it undergoes the same review as the original. One limit held at the time of writing: beyond Claude Science and the Console, just the default grant took effect. These details are given by the Binder Gauntlet guide in Anthropic's anthropics/life-sciences repository.